# Design note: what runs inside, and what reaches outside, a self-hosted Claude Managed Agents server

This note records three decisions to make before agents go live on a self-hosted Claude Managed Agents server.

## Dynamic workflows

Dynamic workflows are a beta feature, and they run agents' scripts inside the server. They're on by default, so an installation has them unless someone acts. The operator should decide explicitly whether to keep them on.

## Images and documents sent by URL

Leaving web tools off doesn't stop URL loading. The server's web and MCP settings don't extend to images and documents that a message sends by URL, and the Claude API can load those from any site. A URL can also carry data to the site that it names. Two controls are available:

- **In the application:** inspect the URLs in any message from an untrusted source before it goes to a session.
- **In the Claude Console:** an organization admin turns off images and PDFs by URL. The right organization is the one that owns the server's Developer API key. Every application in that organization is affected, so list the others that rely on URL sources before making the change.

## OAuth token refresh

Here something has to be opened instead of closed. Refreshing an OAuth token works only when the host of the token endpoint is allowed. If it isn't, the agent keeps access only until its token expires. Identify the token endpoint for each OAuth credential that agents use and allow its host during setup.